**Q: Our cloud security folks lock things down with VPC Service Controls and domain-restricted sharing. I'm about to run the EFS Terraform. Go ahead, or stop?**

Stop and talk to your Anthropic account team first. Either control can block setup of Enterprise Frontier Safeguards (EFS, in beta) on Claude Models on Google Cloud (Google managed). Your Google Cloud account team can help too.

For VPC Service Controls there's a specific requirement: the perimeter must allow the EFS service accounts. Your security team can find them in `cms-setup/accounts.tf` in the Terraform module. They also appear in the commands that link a project and in the commands that give access to your key.